# Planning memo: sorting our cloud deployments for the move off `budget_tokens`

Several of our services still send `thinking.type: "enabled"` with `budget_tokens` on the Messages API. That is extended thinking, a legacy way to give Claude a fixed reasoning budget. Only select models support it, and its status is available or deprecated according to the model and the platform, so we sorted the services by that pairing.

**Migrate first.** The report writer uses Claude Opus 4.6 on Claude Models on Google Cloud (Google managed), and the ticket router uses Claude Sonnet 4.6 on Claude Platform on AWS. Extended thinking is deprecated for both models on those platforms. The same deprecation covers Amazon Bedrock (bedrock-runtime), Claude Models on Google Cloud (Anthropic managed) and Microsoft Foundry hosted on Anthropic, so moving among these five platforms wouldn't change the status.

**Keep for now.** The invoice checker uses Claude Opus 4.5 on Claude Models on Google Cloud (Anthropic managed). Across those same five platforms, extended thinking is available for Claude Opus 4.5 and for Claude Haiku 4.5.

**Confirm the hosting.** The summarizer's plan says only "Claude Opus 4.5 on Microsoft Foundry", which isn't enough to classify it. Microsoft Foundry hosted on Anthropic lists Claude Opus 4.5 and Claude Haiku 4.5 as available, with Claude Opus 4.6 and Claude Sonnet 4.6 deprecated. Microsoft Foundry hosted on Azure lists just Claude Haiku 4.5. The summarizer's owner needs to record which hosting it will use.

**Block upgrades that keep the budget.** Claude 4.7 and later models return a 400 error for extended thinking requests. Any service upgrading that far has to switch to adaptive thinking, the recommended alternative, by dropping the budget, setting the type to `"adaptive"` and choosing an effort level.